Two `error.type` values on a dream, `memory_store_org_limit_exceeded` and `input_memory_store_too_large`, both mention memory stores but describe different limits. Dreams are a research-preview feature of Claude Managed Agents that turns an existing memory store and past sessions into a new store. The first value means that the organization hit its memory-store cap while the pipeline was provisioning working storage. The second means that the input memory store exceeds the pipeline's size limit.